**Error on refresh while the token still had seconds left**

*Token exchange failed about 30 seconds before expiry and the SDK errored. Why not use the cached token until it dies?*

You hit the mandatory refresh. Under Workload Identity Federation, where a JWT from your identity provider is exchanged for a short-lived Claude API access token, the Anthropic SDK must renew its cached token at expiry minus 30 seconds. If that exchange fails, the outcome is an error, because a token so near its expiry isn't safe to keep using.

This is the second tier of the refresh schedule. The first is the advisory refresh at expiry minus 120 seconds, where an unreachable token endpoint is tolerated and the SDK continues with the cached token.